A Claude Code plugin author who wants Claude to draft an agent can follow a ready-made template that pairs a description of the agent with the agent creation system prompt. That template ships with the plugin-dev plugin in the anthropics/claude-plugins-official repository on GitHub, among the examples of the agent-development skill. Its title is "AI-Assisted Agent Generation Template", and the file is named `agent-creation-prompt.md`.